Mid-conversation system messages are accepted by thirteen Claude models: Claude Opus 5.6, Opus 5.5, Opus 5, Opus 4.8, Fable 5.2, Fable 5.1, Fable 5, Mythos 5.2, Mythos 5.1, Mythos 5, Sonnet 5.6, Sonnet 5.5 and Haiku 5.5. Claude Sonnet 5 is excluded. Two related betas share this list, namely mid-conversation tool changes and turn-scoped system messages, which use `clear_at`. Individual platform routes, such as Amazon Bedrock's InvokeModel API, can be narrower.